Two records with `role: "user"` and `model: null` can be quite different things in a Claude Compliance API transcript of a local session (a Claude Enterprise session on a user's machine). In one example, the second record is the typed prompt "Fix the failing test in tests/auth_test.py" with `provenance: null`, and the assistant replies have `provenance: null` and `model: "claude-opus-5-6"`. The opening record stands in for the system prompt: its `text` block has `truncated: true`, and its `provenance` is `{"type": "synthetic_marker"}`.